**The Life of a Claude Skill, Stage by Stage**

This sequence arranges advice from Anthropic's guide to building skills for Claude in the order an author would meet it.

**Stage 1: One hard task.** Anthropic has found that the most effective skill creators begin narrowly. They keep iterating on a single challenging task until Claude gets it right, then pull the winning approach out into a skill. The guide credits this method with making use of Claude's in-context learning and giving faster signal than broad testing.

**Stage 2: A first working version.** The skill-creator skill, which helps people build and iterate on skills, can shorten this stage. By the guide's account, an author who has an MCP server and knows their top 2-3 workflows can build and test a functional skill in one sitting, often within 15-30 minutes.

**Stage 3: Wider coverage.** With a working foundation in place, the author adds multiple test cases. Functional tests are one kind, and they verify that the skill's outputs are correct. They check that outputs are valid, that API calls succeed, that error handling works and that edge cases are covered. The guide's sample is laid out as Given/When/Then: given the project name "Q4 Planning" and 5 task descriptions, when the skill executes its workflow, then the project is created in ProjectHub, 5 tasks exist with correct properties and are linked to it, and there are no API errors.

**Stage 4: Ongoing revision.** The guide describes skills as living documents. Authors watch for undertriggering (no load when needed, manual enabling, support questions about when to use it), overtriggering (loading on irrelevant queries, users disabling it, confusion over purpose) and execution issues (inconsistent results, failed API calls, user corrections).